A transcript from one model call paired with `usage` or a grade from another does not meet the data requirement for hill-climbing a Claude-powered app on an eval. Per case, the full transcript, `model`, `usage` and grade dict must share a single call. Any earlier eval's results layout that delivers this stays in place instead of being replaced. Either way the loop persists its state to disk, so that a multi-round, multi-session effort can be interrupted and its history reviewed. Fresh starts use `.claude/hillclimb/<flow>/` by default.